**Q: SWE-bench Pro, Claude Fable 5.1, 94 out of 100. Can I quote that as its benchmark score, and which output limit was it under?**

It came under two limits. On August 26, 2026, Anthropic ran Claude Fable 5.1 at its default effort once with a 16,384-token output cap and once with a 64,000-token cap, and each run solved 94 of 100 SWE-bench Pro problems. On that sample, the tighter cap didn't change the number solved.

Quote it only as a comparison of the two caps. The 100 problems are a stratified subset drawn from a 482-problem set, and the scores are not comparable with the scores on that larger set. Each cap also has just a single run behind it.